**Q: I installed `@anthropic-ai/sdk` assuming the browser toolset came with a working headless browser and some default site filtering. Where do I switch those on?**

There is nothing to switch on, because neither is included. For the beta browser toolset (`browser_toolset_20260801`), the Anthropic TypeScript SDK ships no browser driver and no URL policy. What it provides is an abstract class, `BetaAbstractBrowserToolset20260801`, and you write a driver, the code that reaches your browser, by subclassing it. The URL policy that checks `navigate` calls is also yours to write, and you pass it as the `urlPolicy` option.

If you want a starting point, the `anthropics/claude-quickstarts` repository on GitHub has an example driver for the Chrome DevTools Protocol: https://github.com/anthropics/claude-quickstarts.